# Briefing: The On-Call Kit and Its Fictional Incident Threads

**What the kit is.** The On-Call Kit, published at anthropics/oncall-kit under the Apache-2.0 license, places Claude in a team's incident channel. When an alert fires, Claude investigates and posts a first-pass diagnosis with a link behind every claim. A human decides what to do, and Claude then watches the fix land and writes down what was learned. The repository describes itself as a reference implementation that is not maintained and does not accept contributions.

**How it is organized.** The kit is built from skills, which are markdown instruction files that tell Claude how to do one job, such as triaging an alert or writing a handoff. Skills refer to capabilities, such as the metrics source or the pager, and never name a specific vendor. A generated file, `STACK.md`, maps each capability to the tool that the channel has connected. A guided setup drafts the playbooks from the team's own incident history.

**The test fixtures.** The repository also contains incident threads that are made up for testing. An example is `test-fixtures/corpus/threads/INC-2025.md`, whose title line reads:

```
# INC-2025 — 2026-06-05 (FICTIONAL — test fixture)
```

That label means the thread is not a record of a real outage. It simulates a chat conversation that opens with a `runner-capacity` alert from alerts-bot. The fictional responder, Mel Ortiz, rules out a cloud quota problem, investigates the autoscaler and nodes, and names the root cause as "kernel update broke cgroup limits on one pool." The fix is a rollback of the node image, and the thread ends in resolution at +55m with metrics back to baseline.